**Scripting workspace cleanup on Claude Platform on AWS**

A script that lists an organization's workspaces and archives unused ones addresses its targets differently from an app that runs inference. Listing, like creating, operates at the organization level. Archiving, like getting or updating, identifies the workspace by an ID in the URL path. For these Admin API workspace endpoints on Claude Platform on AWS, the script can leave out the header that inference and resource calls carry, `anthropic-workspace-id`.